**The system prompt in the Claude Agent SDK**

The system prompt in the Claude Agent SDK is the initial instruction set that defines Claude's behavior, capabilities and response style throughout a conversation. A developer begins from one of three starting points. The minimal default applies when no prompt is set. The `claude_code` preset supplies the prompt that the Claude Code CLI uses. A custom string is a prompt the developer writes, and the SDK sends only that text. The option is named `systemPrompt` in TypeScript and `system_prompt` in Python.